**Claude Opus 4.1 deprecation in the TypeScript Foundry SDK**

Claude Opus 4.1 was marked as deprecated in version 0.3.0 of the Anthropic Foundry SDK for TypeScript, which was released on 2026-06-05. The deprecation mark was listed as an API change. It was one of two features in that version, alongside middleware support in the client. The SDK is kept in `packages/foundry-sdk` of `anthropics/anthropic-sdk-typescript`.